**Q: Before I spend an afternoon in the debugger, are there a few fast tests that show whether my Zoom Meeting SDK setup on macOS is basically healthy?**

Yes. The Meeting SDK macOS 5-Minute Preflight Runbook in the partner-built Zoom plugin (anthropics/knowledge-work-plugins repository) lists three quick probes, and the runbook as a whole is meant for use before deep debugging. The first probe is that SDK initialization and authentication succeed before any attempt to join or start a meeting. The second is that the join/start flow completes once on the target platform without stale state. The third is that the core media controls, which are audio, video and share, respond to the expected events.